Priya runs a small language-tutoring company and wants to feed lesson audio and video from Zoom calls into her own software. She does not want a finished file; she wants the media in its unprocessed form. Her developer asks what the technique is called and where it is documented.

The technique is raw recording. The Zoom plugin, a partner-built Claude plugin in Anthropic's knowledge-work-plugins GitHub repository, includes a use-case guide titled "Raw Recording" under its general skill, at `partner-built/zoom-plugin/skills/general/use-cases/raw-recording.md`. According to that guide, raw recording captures unprocessed audio and video frames directly from the Zoom SDK (software development kit). Because the frames arrive unprocessed, a developer can build custom recording solutions, AI processing and media pipelines on top of them. The guide applies to both Zoom meetings and sessions.